**Briefing: Salesforce, Anthropic and the Meir Amiel interview**

On December 18, 2026, Anthropic published "Salesforce's Meir Amiel on why safeguards belong in architecture" in the Perspectives category of claude.com. The piece is an interview with Meir Amiel, Salesforce's President and Chief Trust and Infrastructure Officer.

*Amiel's role.* Salesforce connects companies to their customers across sales, service, marketing, commerce, and more. Amiel is responsible for the trust and infrastructure foundations those customers rely on every day, which the article lists as availability, security, governance, and compliance.

*The working relationship.* According to the article, the security teams at Salesforce and Anthropic had worked closely together on new security and privacy capabilities intended to make frontier AI more practical for enterprise use. The article also carries a disclosure: Salesforce Ventures is an investor in Anthropic.

*Salesforce's reason for taking part.* Asked why Salesforce worked with Anthropic on safeguards for frontier models, Amiel pointed to the company's history. "Our customers have trusted us with their data for more than two decades," he said. That experience, in his account, was exactly why Salesforce wanted to help think the problem through with Anthropic "rather than wait on the sidelines."

*The product involved.* Amiel said in the interview that Salesforce was part of the private beta of Claude's Enterprise Frontier Safeguards. What encouraged him, he said, was that the two companies had been able to work together on security and privacy capabilities "at the architecture level, not just the policy level." The closing note of Anthropic's article described Enterprise Frontier Safeguards as being in public beta by the time of publication.